A developer at a travel booking company calls the Claude API from a Go service. She needs to send a value in the URL of one request and an extra field in the body of another, but neither appears in the typed structs. Her first idea is to rebuild both requests by hand with `net/http`.

The Anthropic Go SDK can send undocumented parameters through request options, which are values from the `option` package passed to the client or to an individual call. The choice depends on where the parameter travels. `option.WithQuery()` puts it in the query string, and `option.WithJSONSet()` puts it in a JSON request body.

```go
message, err := client.Messages.New(context.TODO(), params,
	option.WithJSONSet("some.json.path", map[string]string{"my": "object"}),
)
```

Here `params` is her `anthropic.MessageNewParams` value and the path is a placeholder. For the URL case, she passes `option.WithQuery()` in the same position.